Switching a C# Claude API client from an API key to an authentication token on a copy used to take two assignments, `AuthToken = token` plus `ApiKey = null`. From Anthropic C# SDK v13 the first assignment suffices, because the new credential displaces the old one of any kind. Leaving credentials out has the opposite effect: the original credential, `BaseUrl` and `ExtraHeaders` carry over to the copy, including when brand-new `ClientOptions` are returned. Both behaviors belong to the `WithOptions` modifier.